**Q: There's a sudden drop in the projected line on our Credit burndown chart in Claude for Government. We aren't planning a big spend that day, so what is it?**

It marks an expiry. The **Credit burndown** chart on the **Analytics** page (**Self-managed tiers** view) steps its projection down on the last day you can use the credits shown as expiring. The size of the step is the amount that would go unspent.

The rest of the chart plots your balance, with markers on days credits were added and days credits expired. It projects forward to the date you are estimated to reach $0, using the 7-day pace: the average daily spend of all the account's active organizations combined over the trailing 7 days.